**Q: I run Claude for an Enterprise organization. When Anthropic first announced it was merging Cowork into chat, did it promise admins any warning before the change reached us?**

It did. In its September 16, 2026 announcement that Claude Cowork and chat were becoming one Claude, Anthropic said Enterprise admins would hear from it at least 30 days before anything changed for their organizations. Cowork was the separate place Anthropic had built for bigger work. The initial rollout went to Pro, Max, and Ultra plans, and Anthropic said at the time that Team and Free plans would follow soon, without giving dates for them. A later update to the announcement, dated October 23, said the unified experience was generally available for Claude Enterprise.